**Connecting application code to an MCP server**

When an application needs to reach the functionality of an MCP server, and to expose that functionality to Claude or to its other components, something has to carry the communication between the two sides. The piece that bridges application code and the server under the MCP open standard is called the MCP client. In the Claude Academy course "Claude with Amazon Bedrock", the command-line code relies on such a client to talk to its server.